Employees of a chemical distributor can search the text inside all company plugins through a small internal search engine. Its indexer re-fetches every zip each hour in case something changed, and the developer wonders whether that is necessary.

It is not. In the Plugins API (Claude Enterprise only; Enterprise Admin API key with `read:plugins`), a version's files never change, and each download counts toward the limit on read requests. One download per version is enough.

The indexer should remember the version IDs it holds and watch two plugin fields, `served_version_id` and `latest_version_id`. When either value is new to it, it lists that plugin's versions and downloads only the missing ones. With the Python SDK:

```python
versions = client.organization.plugins.versions.list(plugin_id, limit=50)

for version in versions:
    if version.id not in indexed_ids:
        to_download.append(version.id)
```

The list is ordered by `created_at` descending and fetches further pages automatically.